**Outbound HTTPS for the Microsoft 365 connector**

The Microsoft 365 connector in Claude Desktop (Claude for Government) runs on each member's machine and calls Microsoft Graph directly from that device. It therefore needs to reach the Microsoft Entra and Microsoft Graph hosts for the tenant's Azure cloud. If the device cannot reach one of them, sign-in or Claude's Microsoft 365 calls fail with a network error that carries no `AADSTS` code. Allowing outbound HTTPS to those hosts fixes the failure.